A claim that a $22.1bn market in 2024 becomes $55.0bn by 2030 at a 16.4% compound annual growth rate can be tested in one line, using the rate as the decimal 0.164 and six years as the exponent:

```
Verify: 22.1 × (1.164)^6 = 22.1 × 2.488 = 55.0 ✓
```

The rule applied is Future Value = Present Value × (1 + CAGR)^n, where Present Value is the base-year market size and n is the gap between base and target year (a 2025 base would give n = 5 for 2030). This is the CAGR projection check in the pitch-deck skill's `calculation-standards.md`, part of the Pitch Agent plugin in anthropics/financial-services.